**Q: Once my Kotlin client is connected, can I hand the MCP server's tool list straight to Claude?**

The Kotlin client in the Model Context Protocol (MCP) "Build an MCP client" tutorial converts the tools first. It calls `mcp.listTools()`, maps each MCP tool to an Anthropic Java SDK tool, and stores the result in `tools`, a `List<ToolUnion>` that is passed to Claude.

```kotlin
val toolsResult = mcp.listTools()
tools = toolsResult.tools.map { tool ->
    ToolUnion.ofTool(
        Tool.builder()
            .name(tool.name)
            .description(tool.description ?: "")
            .inputSchema(
                Tool.InputSchema.builder()
                    .type(JsonValue.from(tool.inputSchema.type))
                    .properties(tool.inputSchema.properties?.toJsonValue() ?: EmptyJsonObject.toJsonValue())
                    .putAdditionalProperty("required", JsonValue.from(tool.inputSchema.required))
                    .build(),
            )
            .build(),
    )
}

private fun JsonObject.toJsonValue(): JsonValue {
    val mapper = ObjectMapper()
    val node = mapper.readTree(this.toString())
    return JsonValue.fromJsonNode(node)
}
```

Each tool carries over its name, description and input schema. When a tool has no description, `tool.description ?: ""` substitutes an empty string. The `toJsonValue()` helper uses Jackson to turn a kotlinx.serialization `JsonObject` into an Anthropic SDK `JsonValue`.